Reporting stale reasoning and acting on it use the same switch in the Claude Messages API. On models with preserved thinking, such as Claude Fable 5.1, editing an earlier turn invalidates later `thinking` blocks. To only list those blocks, leave `block_binding` out: the model receives the same input as before, and a request that returns without an error carries one `thinking_mismatch_allowed` entry per failed block. To opt a request into enforcement, set `prefix_mismatch_behavior` inside `thinking.block_binding`. Either way the request needs the beta header `thinking-binding-controls-2026-08-01`.